**I submitted my plugin to the Claude plugin directory last week. I figured the checks were a one-time thing at submission, so later commits go through untouched. Right?**

No, later commits get checked too. After you submit a plugin, the Claude plugin directory follows a branch or tag in your repository, and a scan runs on every new commit that the directory picks up from it. Each scan re-checks the plugin's files and also runs a security scan. You'll find the results on the plugin's page in the developer portal at claude.ai/directory/manage. That is a different place from the validation report, which appears in the submission form when you select **Validate** before submitting.